**Handing off billing or analytics in Claude Enterprise without making someone an Owner**

Someone in finance can receive Billing access in a Claude Enterprise organization with neither chat nor Claude Code attached. An engineering lead can receive view access to Analytics together with Claude Code. Neither person has to be given the Owner role, because a custom role may carry admin permissions, user capabilities, or both. Roles built this way, such as "Finance" and "Engineering Lead", are called admin delegation roles.